Mei maintains both the website and the phone app for a community cycling club. The two are built with different frameworks, the website with Next.js and the app with Expo, so a login example written for one may not fit the other. She wants sample code suited to each.

The Clerk plugin for Claude, which adds Clerk authentication to an app, is one answer. Its Claude marketplace listing says that it provides framework-specific examples for Next.js, React, Expo and more through natural language prompts. "Framework-specific" means that an example is written for the particular toolkit a project uses, and a natural language prompt is a request in ordinary words. After adding the plugin from claude.com/marketplace/plugins/clerk, Mei could ask Claude for a Clerk sign-in example for Next.js, then ask again for Expo. The listing names those three frameworks and indicates that others are covered too.